Half an error message arrived in the team chat at a wine importer: `the CA that you supply is not usable`. The developer wiring Claude to the shipment tracker had cut off the rest before pasting it.

The missing half matters most. When MCP tunnel setup in Claude Enterprise refuses your certificate authority (CA), the rest of the message names the requirement that wasn't met. On Helm, read the whole line in the setup log:

```bash
kubectl -n mcp-tunnel logs job/mcp-tunnel-setup
```

Meet that requirement. If doing so takes a new CA, order is important, because a tunnel holds two CAs at most. Provided no install uses the CA that setup refused, have an Owner revoke it before you add the new one. Confirm that condition first, since revoking a CA makes requests fail immediately on any install still using it.